Noah, an onboarding coordinator at an architecture firm, wants a script that finds every new-starter guide in Confluence Cloud and then reads each one. His code is written against the v2 REST API, where he can't find a way to search, and he worries that using the older API means rewriting everything.

No rewrite is needed. The endpoint reference of the confluence-api skill in Anthropic's claude-tag-plugins repository says that CQL, Confluence's search syntax, lives in v1 and that there is no v2 search. It adds that v1 search can be mixed freely with v2 reads, because both return the same numeric IDs.

Noah searches with `GET /rest/api/content/search`, setting its `cql` parameter to:

```
type = page AND title ~ "onboard*" ORDER BY lastmodified DESC
```

He then passes each returned ID straight into `GET /api/v2/pages/{id}`.